"Run the tests of the api package and tell me what failed," a user tells a coding agent on `claude-opus-5-6`. Claude's first response is a call to `run_tests`, which needs 4 minutes. The application marks it as running at once, so the second response is a note that the tests are running, followed by a `wait` call. Four minutes on, the application supplies the `wait` result and the outcome (227 passed, `test_login` failed), and the third response names the failure. This exchange uses async tools on the Claude Messages API.